A graduate student runs her lab's web application on a rented Hostinger server. It felt slow overnight, and she wants to see how the machine behaved, review which traffic it allows in, and look after its snapshots, ideally without leaving the editor where she is debugging.

For Hostinger VPS (virtual private server) machines, the Hostinger Connector plugin lets Claude control three things from Claude Code: firewalls, snapshots and monitoring. Monitoring answers her first question, and the plugin listing gives an example prompt that matches it: "show VPS metrics for the last 24 hours". The firewall and snapshot work is requested the same way, by describing what she wants so that Claude chooses the right tool.